Four pieces of information are always needed when a workload asks Claude Platform for a federated token. The OIDC JWT from the identity provider travels in `assertion`. The federation rule to evaluate is identified by its `fdrl_...` tagged ID in `federation_rule_id`. The Anthropic organization is given as a UUID in `organization_id`. A fixed string, `urn:ietf:params:oauth:grant-type:jwt-bearer`, fills `grant_type`. Together they form the JSON body of an RFC 7523 `jwt-bearer` grant, and the Workload Identity Federation endpoint that receives it is `POST /v1/oauth/token`.